**How launchers show up when resume refuses an SSH host**

Unreadable managed settings on a Linux or macOS SSH host, an unusable launcher named in those settings, or no answer from the host about its launcher all give the same result in Claude Desktop's `main.log`: the line on whether conversations on the host may be resumed ends in `launcher_not_told`. A host whose launcher finds Claude Code on its own is reported on that line with one of three other words: `install_lacks_launcher`, `host_goes_by_launcher` or `launcher_file`.